The usage question in Anthropic's Verification Portal asks what an AWS account or Google Cloud project is used for. It might appear when the person who started a cloud account link for Claude Platform user profiles returns to complete the verification. For an account or project that serves the platform's end customers, the selection is **Customer use**. Revising the answer at a later date might require help from Anthropic support.